Paths such as `baseline/inputs/case_3.pdf` are written from the flow root no matter how a hill-climbing eval report for a Claude app gets viewed. In the claude-api skill's workflow, the full viewer uses an attachment's `ref` to render the file. The other report variant shows only links to the trace files, which leaves the user and the transcript-reading analyzer to follow each `ref` and open the file themselves. That link-only variant, which renders no artifacts, is the lite report.